**Q: Back in August 2025 I updated Claude Code on my Windows laptop and found a second entry for my project in `.claude.json`, without my old history. Did I break something?**

Probably not. Claude Code 1.0.68 (August 4, 2025) improved the Windows permission checks for allow / deny tools and for project trust, and a known side effect was that it could create a new project entry in `.claude.json`. The release did not say it would carry history over. Users who wanted their history in the new entry were told to merge the history field manually, and the merge was optional. This change was specific to Windows, and the new entry was a possibility, not something every project got.